Tomás plans to show the road trip planner quickstart to a few friends at a meetup and would like to avoid an awkward wait when he types his first question. He asks how to start the app and when it gets ready.

After provisioning, he runs:

```bash
npm run dev
```

Then he opens http://localhost:3000. This quickstart, from Anthropic's claude-quickstarts repository, creates its Managed Agents session when the page loads, one session per browser. The session is tracked by a cookie named `roadtrip_planner_session_id`. Creating it on load means the sandbox is warm before the first question, so Tomás can open the page while he introduces the demo and start typing afterward.